The application-tracker skill is part of Recruiter BFF, a job search plugin in the Claude marketplace. It keeps the user's job applications in a plain CSV file in the user's own folder, and it reports on the application pipeline. Phrases that call for the skill include "I applied to X," "add this to my tracker," and "what's in my pipeline."